A data journalist who codes her own tools runs a multi-agent fact-gathering session on Claude Managed Agents. In her observability backend the trace shows one agent handing work to another, and then the first agent's follow-up seems to vanish.

It landed in a different trace. Among the Claude API's OpenTelemetry spans (beta, Claude API only, delivered through a telemetry destination registered in the Console), each `anthropic.session.turn` span is one agent turn on one thread, and a thread is one agent's conversation. A turn on another thread nests under the turn that called it. A turn that starts because another thread replied has no parent request, so it begins a new trace.

Opening the original trace ID therefore shows only part of the run. She should query by `anthropic.session.id`, which the session's spans carry across traces, to find those reply-triggered turns.